A research lab's technician inherits a Linux box with Claude Code already installed. Before anyone creates anything on claude.ai, she wants a quick way to know whether the install can execute cloud sessions for the lab.

One command checks whether the host is ready to be a runner, the process that executes sessions in a Claude Code self-hosted environment (public beta, Team and Enterprise plans):

```bash
claude self-hosted-runner --help
```

On a ready host, it prints the runner's usage text, with flags such as `--environment-secret-file`. If she sees the general `claude --help` output instead, the installed version is older than 2.1.224 and she needs to update Claude Code. When `claude` runs from a container image, the fix is to rebuild the image with version 2.1.224 or later.